# Runbook: the recurring drift check for Claude Platform resources

**Purpose.** Drift means that someone changed a resource outside Terraform, so it no longer matches what Terraform expects. This routine finds drift in resources managed by the Anthropic Terraform provider (`anthropics/anthropic`).

## Commands

Put both commands on one schedule:

```bash
terraform plan
terraform plan -refresh-only
```

The plain plan catches drift. The `-refresh-only` run shows a particular change worth watching for: a federation rule that someone enabled in another workspace.

## Timing limit

The refresh-only plan reveals that federation change only while no `terraform apply` has happened since it was made. Suppose a colleague enables a rule in an additional workspace on Tuesday morning:

| Order of events after the change | Does `-refresh-only` show it? |
|---|---|
| Scheduled check, with no apply in between | Yes |
| An apply, then the scheduled check | No |

A clean refresh-only result that follows an apply therefore doesn't rule out such a change.

## Handling the files involved

The check works against Terraform state, the record of managed resources. Confirm that the state sits in a remote backend with all of these properties:

- encryption
- versioning
- access logging and access control
- locking
- readable only by the pipeline that applies it

Suitable choices include HCP Terraform, GCS with a customer-managed key, and S3 combined with a KMS key and least-privilege IAM.

If the scheduled run saves a plan or leaves state or plan artifacts in CI, protect them as secrets. Keep `.tfstate` files out of commits entirely, including when you want to show a teammate what the check found.